**Moving the checker into application code does not remove its cost**

After dropping checker subagents from a Claude Managed Agents (beta) Q&A or tutoring agent, a developer might instead open a second session to grade each reply, call a model to vote, or loop until a different answer appears. Every answer still pays for that additional model work, wherever it is launched from. These techniques are all forms of a client-side second pass, and an agent that takes questions one at a time should go without one.